Why might a custom Skill in claude.ai or Claude Cowork have gone unscanned in a Claude Enterprise organization? One reason is age: Skills present before scanning was enabled aren't covered, since only later uploads and edits by members are checked. Another is the organization's data handling configuration, because setups such as HIPAA readiness, zero data retention (ZDR) or customer-managed encryption keys (CMEK) fall outside the feature. Both limits belong to the **Plugin security scanning** setting.